A backend developer has several cloud workspaces listed on her account. When she starts a cloud session from her terminal with `claude --cloud`, she would like it to land in the same one each time, and she can't tell how the choice is being made.

Claude Code has a setting for this: `remote.defaultEnvironmentId`. It names the default cloud environment for the cloud sessions she creates from the CLI. The value is a string holding an environment ID. IDs come in two forms, `env_...` for an Anthropic-hosted environment and `ccpool_...` for a self-hosted one.

The key is unset by default, and in that state Claude Code picks an environment from her list. Setting it makes the choice hers:

```json
{
  "remote": {
    "defaultEnvironmentId": "env_0123abcd"
  }
}
```

A `ccpool_` ID works only from user settings, managed settings, or the `--settings` flag.